**Placement of new text: four positions, two outcomes**

Placement determined what 25 added tokens did to the prompt cache in Anthropic's October 20, 2026 Messages API test on Claude Fable 5.1, Claude Opus 5.5, Claude Sonnet 5.5, and Claude Haiku 5.5. In a 101,000-token conversation, text at either the front or the end of the system prompt led to no reads and a complete rewrite. Sent as a mid-conversation system message, or at the end of the newest user turn, only that text was written. System prompt edits can also get a 400 error on these models when an earlier thinking block is sent back.